A user who has already built skills, plugins and connectors does not need to configure them again in the browser. They are present because a full Claude Cowork session now runs in the browser's side panel. That panel belongs to Claude in Chrome, the Anthropic extension, which Anthropic describes as putting "Your whole setup, in the side panel."